An audiobook-script service resumes chapters that were cut off and appends the new text to what it already saved. Occasionally a passage appears twice, and some resumed requests end in a refusal with no backup tried.

Both symptoms follow from how Resumable Messages works with server-side fallback, the beta Claude API feature (header `server-side-fallback-2026-07-01`) that retries safety-classifier refusals through the `fallbacks` field.

When a fallback model takes over, it doesn't continue from the break. It starts the interrupted text again, so the service should replace its partial text rather than append to it.

The refusals have a different cause. A request that resumes after `max_tokens` or after the server timeout gets no fallback, so the service needs its own handling for a refusal on those requests.